**Skills in Claude Code**

Skills are something a Claude Code user can write, and Claude Code follows them when a task calls for them. The task at hand determines when a skill comes into play. Writing skills for Claude Code is one of the topics taught in Build with Claude, a Claude Academy collection at academy.claude.com that covers Claude Code, the Claude API, and agents.